Availability of the text editor tool, Claude's Anthropic-defined tool for viewing and editing text files, covers all models through the Messages API. It is offered on seven platforms: the Claude API, Amazon Bedrock, Amazon Bedrock (bedrock-runtime), Claude Platform on AWS, Claude Models on Google Cloud (Anthropic managed), Claude Models on Google Cloud (Google managed) and Microsoft Foundry. Its status is stable on each of them.